Claude Managed Agents self-hosted sandboxes (beta) support twenty models:

- Fable: `claude-fable-5-2`, `claude-fable-5-1`, `claude-fable-5`
- Mythos: `claude-mythos-5-2`, `claude-mythos-5-1`, `claude-mythos-5`, `claude-mythos-preview`
- Opus: `claude-opus-5-6`, `claude-opus-5-5`, `claude-opus-5`, `claude-opus-4-8`, `claude-opus-4-7`, `claude-opus-4-6`, `claude-opus-4-5-20251101`
- Sonnet: `claude-sonnet-5-6`, `claude-sonnet-5-5`, `claude-sonnet-5`, `claude-sonnet-4-6`
- Haiku: `claude-haiku-5-5`, `claude-haiku-4-5-20251001`

Two of these IDs, one Opus and one Haiku, end in a date suffix.